**Memo or table: choosing a Corporate Legal diligence skill**

When a deal team wants a grid in which each document gets a row, each data point gets a column, and each cell carries a citation to its source, the skill to run is `/tabular-review`. When the team wants issues pulled from data room (VDR) documents under its own house categories and materiality thresholds and written up in house memo format, the skill is `/diligence-issue-extraction`. Both come with the Corporate Legal plugin in Claude Cowork.